**Starting a one-page memo with Claude, stage by stage**

Pick a reader, agree on a structure with Claude, settle a thesis, and then proceed paragraph by paragraph, giving feedback along the way. The memo covers what will look most different about your work a year from now and how you will experiment your way there. The point is continuous involvement, from structure through each piece to the whole. This is the writing exercise in lesson 20 of Claude Academy's AI Fluency for Scientists (beta).